Claude's memory has exclusions that remain even when the user has turned on "include sensitive topics in memory." These include sensitive identification numbers (SSN, government ID numbers, etc.), criminal history, immigration status, or anything that violates Anthropic's Acceptable Use Policy (AUP). Anthropic said on August 25, 2026 that the purpose is to protect users' safety and privacy. When Claude is unable to update memory with any of this information, it informs the user.